# Review: a thumbprint allow list for the Claude Science desktop app on Windows

A proposed change to an organization's security software concerns the standalone Claude Science desktop app for Windows. That app has closed (access ended December 16, 2026, or January 8, 2027 for Enterprise), and Claude Science is now in Claude. The change edits a list of SHA-1 thumbprints, the values that identify individual signing certificates:

```diff
- 0D7581D2C51C59DF686C3000C70BF543F9F6C6CB
+ 60C2D9C51F09822FFF4F194DE9EEDB67451292D1
```

The author's note reads: "Swapping in the new certificate, since the old one expires anyway."

**Comment 1: don't remove the first value yet.** `0D7581D2C51C59DF686C3000C70BF543F9F6C6CB` belongs to the certificate used through version 0.1.60. `60C2D9C51F09822FFF4F194DE9EEDB67451292D1` applies from version 0.1.61 and is valid until October 28, 2027. Both stay on the list until every PC runs version 0.1.61 or later.

**Comment 2: expiry isn't a reason to drop it.** Each signature carries a trusted timestamp. For that reason, Windows keeps treating versions signed with the certificate used through 0.1.60 as validly signed even after that certificate expires.

**Comment 3: prefer a publisher rule.** The app is signed by Anthropic, PBC. Security software that allows apps by their signature should allow that publisher instead of one exact certificate, because renewal produces a new thumbprint.

If the team keeps thumbprints, the corrected list holds both values:

```text
60C2D9C51F09822FFF4F194DE9EEDB67451292D1
0D7581D2C51C59DF686C3000C70BF543F9F6C6CB
```